A product manager's reporting bot needs ticket counts from one hosted tool server and a sales chart from another. The developer currently makes one Claude call per server, stitches the answers together, and assumes that the chart picture is out of reach.

Both limits disappear with the MCP connector, the beta Claude Platform feature that connects the Messages API to remote Model Context Protocol (MCP) servers. A single request can connect to multiple MCP servers. The developer lists each one in the `mcp_servers` array under its own unique `name`, and adds exactly one `mcp_toolset` per server to `tools`:

```json
"tools": [
  {"type": "mcp_toolset", "mcp_server_name": "tickets"},
  {"type": "mcp_toolset", "mcp_server_name": "sales"}
]
```

The connector can also get images from MCP tools, such as charts and screenshots, which covers the sales chart.